`generate_tool_call_response()` followed by `append_messages()` is the Python recipe for adding a user message after a tool call in the Claude SDK tool runner (beta). Skip any message whose `stop_reason` isn't `"tool_use"`, compute the tool response, and, when it isn't `None`, append Claude's message, the response, and your follow-up together. `max_iterations=10` bounds the loop, and `get_weather` is your tool.

```python
runner = client.beta.messages.tool_runner(
    model="claude-opus-5-6",
    max_tokens=1024,
    max_iterations=10,
    tools=[get_weather],
    messages=[{"role": "user", "content": "What's the weather in San Francisco?"}],
)

for message in runner:
    if message.stop_reason != "tool_use":
        continue

    tool_response = runner.generate_tool_call_response()
    if tool_response is not None:
        runner.append_messages(
            message,
            tool_response,
            {"role": "user", "content": "Please be concise."},
        )
```